Claude can still search and fetch the web from a Microsoft Foundry deployment hosted on Azure, though only in basic form. You give up three things there: dynamic filtering, response inclusion and cache bypass. The reason is a version ceiling, because Azure hosting supports nothing later than the basic releases of the two tools. Those releases are named `web_fetch_20250910` and `web_search_20250305`, and a Hosted on Anthropic deployment is needed to go past them.